Looking at a month of planned posts, a landscaper wants to tell at a glance which ones need new artwork and which don't. The content calendar in the worked example for the social-content-engine skill, in Anthropic's small-business plugin, is laid out to show that. Its columns are Date, Channel, Path, Theme, Asset type and Angle.

The Path column says how each row gets made: Canva (social), a repurpose of an earlier design, or text-only. The themes used are Useful, Offer, Proof and People. Three rows from the sample HVAC company's July calendar show all three paths:

| Date | Channel | Path | Theme | Asset type | Angle |
|---|---|---|---|---|---|
| Jul 8 | Instagram feed | Canva (social) | Useful | Square post | "what that rattling noise means" |
| Jul 8 | Facebook | Repurpose of Jul 8 IG | Useful | 1200×630 | same |
| Jul 11 | Email | Text-only | Offer | Email body | "your plan renews Aug 1" |